**Why an empty reply still shows output tokens**

An empty string returned by Claude through the Messages API still comes with a non-zero output token count. The mismatch arises from two processing steps: a request is converted into a model-suitable format on the way in, and the output is parsed on the way out. What a developer sees in the request or response therefore differs from what is counted. Since Anthropic's API bases both billing and rate limits on token counts, the figures to consult are the ones in the `usage` object, such as `output_tokens`.